**Retrying the Claude CLI binary download**

*"Couldn't download Claude Code" in Claude Desktop on 3P. Restarting always retries it, right?*

Not always. The Claude CLI binary is the agent helper that Claude Desktop on third-party (3P) uses to run chats, tasks, and Code sessions. The app tries that download again after a restart unless `isClaudeCodeForDesktopEnabled` is `false`, the value that turns Code off. With that setting in place, a restart doesn't start another attempt.

The user can trigger an attempt directly by starting a new conversation or task. Claude Desktop 4.23118.0 or later has one more trigger: clicking **Import** in the claude.ai import wizard also tries the download. If the earlier transfer was only interrupted, another attempt is all it needs.